**Only managed, Agent SDK and force-enabled plugin hooks fire**

Suppose hooks on a Claude Code machine run only when they come from the organization's managed settings, from in-process registration by the Agent SDK, or from a plugin that managed settings force-enable with `enabledPlugins`. That pattern is the effect of the managed setting `allowManagedHooksOnly` having the value `true`. An application built on the Agent SDK therefore keeps its in-process hooks under this policy, and an administrator has two ways to deliver hooks: write them into managed settings, or force-enable the plugin that contains them.